**Q: Does every Claude Desktop on 3P deployment on Amazon Bedrock need an IAM Identity Center permission set?**

A: Not every one. The named-profile approach (`inferenceBedrockProfile`) and in-app AWS sign-in (`inferenceBedrockSso*`) both use IAM Identity Center to issue per-user AWS credentials, so they need one. With a bearer token (`inferenceBedrockBearerToken`) or identity provider sign-in (`inferenceIdpOidc`), you skip creating it.

If your approach needs it, create the permission set in the IAM Identity Center console with an inline policy that allows Amazon Bedrock inference. Creating it is only part of the job. You also assign the permission set to the AWS account that hosts Amazon Bedrock and add the users or groups who should have access.